An architect designing a multi-agent help desk worries that the lead agent will accept a helper's conclusion without any way to verify it. The runbook of anthropics/single-agent-loop-kit addresses this in step 4, calling a subagent as a tool, which asks that the main agent check the conclusion against data.

The kit's as-tool example run of 2026-10-09, made with `KIT_MODEL=claude-opus-5`, could not meet that requirement. Its main agent was the router, and the router has no data tools. All it had was the evidence list inside the result that `diagnostics` returned. The README names this as something the run does not show, so the architect should not treat the run as a demonstration of a main agent checking a tool's conclusion against data.